# Design note: governing Claude Code plugins in an organization

**Context.** Engineers extend Claude Code with plugins, which are directories of skills, agents, hooks and MCP servers installed as a unit. They usually get them from marketplaces, the catalogs that list plugins and their locations. This note records what a policy owner should know before setting rules.

**How marketplaces are classified.** Claude Code assigns a tier according to the marketplace's name:

- *Official* covers Anthropic's official names, among them `claude-plugins-official` and `claude-code-plugins`.
- *Community* covers Anthropic's community names, such as `claude-community`.
- *Third-party* covers everything else.

The names in the first two tiers are accepted for marketplaces sourced from `github.com/anthropics/` repositories.

**Where an internal marketplace lands.** A catalog published by the organization itself is third-party, and so is one published by an individual coworker. A blanket rule against third-party marketplaces would therefore also describe the company's own catalog, which is worth remembering when wording a policy.

**What the tier does not change.** A plugin from any of the three tiers can execute code with the privileges of the user who installed it. Reviewing a plugin before installation applies to official and community plugins just as it does to third-party ones.

**Available controls.** Managed settings give an organization these options:

| Goal | Control |
|---|---|
| Limit where plugins come from | Allowlist marketplaces |
| Keep out a particular catalog | Block marketplaces |
| Make sure people have a given plugin | Force-install plugins |
| Restrict loading for a single session | Turn off session-only loading |

An organization that publishes its own catalog can combine these, for instance by allowlisting its marketplace and force-installing a plugin that every engineer needs.